The OAuth apps page in the Claude Console (https://platform.claude.com/customers/oauth-apps) is the starting point for moving a Sign in with Claude (beta) app to RS256-signed ID tokens. The steps require the Admin role in the Claude Console organization:

1. Open the app from the OAuth apps page.
2. On the **Settings** tab, set **ID token signing algorithm** to **RS256**.
3. Click **Save changes**.

Setting the same field to **ES256** reverses the switch.